**Q: Where did "List Tools" go? I used the MCP Inspector a while back and always clicked that to see my server's tools.**

That button belonged to version 1 of the MCP Inspector, where you had to click "List Tools" to see everything your server provided. Version 2, which is what `mcp dev` from the Python MCP SDK now launches, has no such button: the Tools tab lists your MCP server's tools directly. The steps in version 2 are to turn on the switch on your server's card, open the Tools tab, and pick the tool you want to test from the list.